"Usage Reporting & Analytics" is a use case in the general skill of the Zoom plugin, a partner-built Claude plugin in Anthropic's knowledge-work-plugins GitHub repository. The guide explains how to get meeting statistics, usage reports and billing data from Zoom. It uses Zoom's reporting APIs to track meeting usage and participant statistics, and to generate analytics for billing, compliance or business intelligence. Under the skills needed, it lists one entry, zoom-rest-api, marked as primary. The file sits at `partner-built/zoom-plugin/skills/general/use-cases/usage-reporting-analytics.md`.